Reaching the end of a `foreach` loop over a Claude API stream does not prove that the whole response arrived, because the stream may have ended early. A PHP job that saves Claude's answer should test for this before reading the message and can throw an exception when the test fails. With the Anthropic PHP SDK's `MessageAccumulator`, the test is `isComplete()`, which is `false` in that case.

```php
use Anthropic\Lib\Streaming\MessageAccumulator;

$accumulator = MessageAccumulator::forMessages();
foreach ($stream as $event) {
    $accumulator->accumulate($event);
}
if (!$accumulator->isComplete()) {
    throw new RuntimeException('The stream ended early');
}
$message = $accumulator->message();
```